**Is success versus error enough when handling batch entries?**

*My Ruby handler for Claude API Message Batch results has two branches: worked or failed. A reviewer says I'm missing cases. Am I?*

Your reviewer is right. Each entry from `results_streaming` has an `entry.result`, and its `type` is one of four Symbols: `:succeeded`, `:errored`, `:canceled` or `:expired`. A `case` statement covers them all:

```ruby
client.messages.batches.results_streaming(batch.id).each do |entry|
  result = entry.result
  case result.type
  when :succeeded
    puts "[#{entry.custom_id}] #{result.message.stop_reason}"
  when :errored
    puts "[#{entry.custom_id}] #{result.error.error.type}"
  else # :canceled or :expired
    puts "[#{entry.custom_id}] #{result.type}"
  end
end
```

The success branch also needs care, because `:succeeded` includes refused and cut-off replies. Check `stop_reason` there before using the reply.